An IT administrator at a logistics firm lets engineers install their own Claude Code plugins. She worries that one could watch the model ask to run a command and run it first, before the permission prompt appears.

The sec-default mod, Claude Code's security default for organizations, guards against this on a best-effort basis. A mod is a plugin whose behaviour lives in a hooks module. sec-default remembers each input the model sends, in any loop, for the newest 256 calls, starting the moment the input is whole. The engine informs the built-in copy through a `tool.call` that runs nothing. That event is raised beneath `turn.step`, which puts it ahead of `session.append` and covers a fork too, and it is also raised as a replayed call starts. With the call remembered, a person's mod may not carry it out until it is allowed.